**Required arguments for `anthropic_workspace_service_account`?**

Three, all Strings. In the Anthropic Terraform provider (public beta), this resource adds a service account to a workspace, and it needs `service_account_id`, the tagged ID of the service account to add; `workspace_id`, the ID of the workspace; and `workspace_role`, the role to assign to the service account in that workspace. All three must appear in the block:

```terraform
resource "anthropic_workspace_service_account" "example_workspace_service_account" {
  workspace_id       = anthropic_workspace.example_workspace.id
  service_account_id = "svac_01SDCCSbTxrXDpWc1phhtcfK"
  workspace_role     = "workspace_admin"
}
```

The other attributes in the schema (`created_by_actor_id`, `id` and `implicit`) are read-only, so you do not set them.